The transcript store holds Claude Code's saved conversations in folders. In v2.1.214, reopening a stopped background session began restoring its saved conversation even when a folder in that store can't be read. A background session is a full Claude Code conversation that runs without a terminal attached and is listed in agent view, the research-preview screen opened with `claude agents`.